Three addresses on the alert list mean three test emails. After you finish email setup on a self-hosted Claude Managed Agents server, each recipient should be sent a trial message, and each attempt tells you whether the SMTP server accepted it. The tool for this ships in the server's own `cma-server` binary as the subcommand `check-mail`. Give it the settings with `-config /etc/cma-server/config.yaml` and one address with `-to`. On Kubernetes, a test for `alerts@example.com` looks like this:

```bash
kubectl -n cma-server exec deployment/cma-server -- /usr/local/bin/cma-server check-mail \
  -config /etc/cma-server/config.yaml -to alerts@example.com
```